After a merger, a railway-signaling company inherits several Claude organizations, each enrolled in different special access arrangements with Anthropic. The developer consolidating them wants to add Enterprise Frontier Safeguards (EFS, in beta) and is guessing which enrollments might clash.

Guessing is unnecessary. EFS can't be combined with some Anthropic access programs, so a company that wants EFS should tell Anthropic which programs its organizations use. Either of two contacts works: the company's Anthropic account team, or Anthropic support (https://support.claude.com/en/articles/9015913-how-to-get-support).

One combination is allowed: the Cyber Verification Program can be used together with EFS. For the rest, the developer lists the programs for each organization, including the ones that came with the merger, and sends that list to one of those contacts.